Finding the next unopened decision in a plan takes one press of a button at the bottom of the page. The button carries a label like "3 to answer", and its target is the next decision the reader has not opened so far. The decisions themselves are numbered. Numbered decisions and this bottom button are both features of the single HTML page that the html-plan plugin produces.